**Mostly thinking, then a cut-off answer**

A long task on Claude Sonnet 5 can come back nearly all thinking, with the answer cut short and `stop_reason: "max_tokens"`. Adaptive thinking has used much of a tight output budget in that case. Two fixes work: a larger `max_tokens` value, or lowering the effort parameter to `medium`. Prevention at `high`, `xhigh` or `max` effort means leaving spare room in `max_tokens` for both thinking and tool calls.